**Using AWS keys instead of an Anthropic API key to create a vault credential**

The request below has no `$ANTHROPIC_API_KEY`. It proves identity with an AWS access key ID, a secret access key and a session token, and curl signs it. This is the Create a Credential call of the Managed Agents beta on Claude Platform on AWS, and the scheme it relies on is AWS SigV4 signing.

```bash
curl https://aws-external-anthropic.$AWS_REGION.api.aws/v1/vaults/$VAULT_ID/credentials \
    -H 'Content-Type: application/json' \
    -H 'anthropic-version: 2026-10-21' \
    -H 'anthropic-beta: managed-agents-2026-04-01' \
    --aws-sigv4 "aws:amz:$AWS_REGION:aws-external-anthropic" \
    --user "$AWS_ACCESS_KEY_ID:$AWS_SECRET_ACCESS_KEY" \
    -H "x-amz-security-token: $AWS_SESSION_TOKEN" \
    -H "anthropic-workspace-id: $ANTHROPIC_AWS_WORKSPACE_ID" \
    -d '{"auth": {"token": "bearer_exampletoken", "mcp_server_url": "https://example-server.modelcontextprotocol.io/sse", "type": "static_bearer"}}'
```